Halfway through a long chat about next year's spending, a budget analyst realizes the discussion should become a presentation. He'd like to ask for it right where he is.

Design and Slides, in beta in Claude Desktop for Claude for Government, have typed commands. He types the command, then what he wants, and sends the message:

```
/slides a five-slide summary of next year's spending plan
```

For a poster, mockup, or web page, the command is `/design`. Both work in the home screen's message box. In Claude Desktop 7.37095.0 or later, they also work in the message box of an open chat, an open task, or a project's page, which he reaches by going to **Projects** and clicking the project's card. On an earlier version (6.6395.0 is the minimum), he can use the home screen. He sees only the commands for the types that his administrators turned on.